**Receiving session events from the Zoom Video SDK on Linux**

Session events reach a C++ application using the Zoom Video SDK for Linux through an `IZoomVideoSDKDelegate`, the interface for event callbacks. The application registers its delegate by passing a pointer to `addListener`, and it takes the delegate off again by passing the pointer to `removeListener`. Neither call returns a value, and both are made on the main `IZoomVideoSDK` object.

```cpp
void listen(IZoomVideoSDK* sdk, IZoomVideoSDKDelegate* listener) {
    sdk->addListener(listener);
}

void stopListening(IZoomVideoSDK* sdk, IZoomVideoSDKDelegate* listener) {
    sdk->removeListener(listener);
}
```